**Spotting the changed prefix from your own logs**

A plugin connects midway through a Claude Fable 5.1 conversation and adds a tool, so preserved thinking treats the existing thinking blocks as mismatched. The Claude API's `anthropic-thinking-prefix-mismatch` header might explain this, but it is unpublished, can be missed on streamed responses and may not pass through a partner cloud's proxy. An application that hashes its canonical `system`, its name-keyed `tools`, and `messages` up to every replayed thinking block can find the request where a hash changed. That set of hashes is the client-side digest.